# The unified Claude experience on Team plans: what happens inside a chat

Claude used to ask people to pick between chat and Cowork before starting. The unified Claude experience removes that choice on web, desktop, and mobile. Every chat begins the same way. If the task turns out to need code execution or work with files, Claude carries the same chat into a Cowork cloud session, an environment that Anthropic manages, and hands back the finished work for review. Nobody is prompted to switch modes. On Team plans the feature is listed as **Chat and Cowork unified** under Organization settings > Capabilities.

The cloud environment is isolated and belongs to one chat. Each chat that needs one receives its own virtual machine. Once that machine has been idle for a few minutes, it is stopped and its disk is stored as an encrypted snapshot. The environment expires 30 days after its creation.

Work is not tied to the device where it began: a member can start a task on the web and pick it up on desktop or mobile. Access to the member's own computer is optional. A user who wants Claude to work with local folders and applications links the computer through Claude Desktop.

Because longer tasks run remotely, the organization must have **Cloud code execution and file creation** turned on. Neither Cowork nor Cowork in the cloud has to be on. Organizations that use zero data retention (ZDR) can't get the unified experience yet.